**`bash` confirmations and a moving shell**

A `bash` call whose `evaluated_permission` is `ask` needs a `user.tool_confirmation` event with your decision in Claude Managed Agents (beta). In a session with async tools, where the agent keeps working while calls are open, the wait holds that one call and doesn't stop the agent's other work. Expect the shell's state to change during the wait. A reviewer can't count on the shell being as it was when the agent made the call.